Sessions start fine on a radio station's new playlist-cleanup agent, but none of its shell commands ever run. The developer launched only one program, the server, and expected it to do everything.

In self-hosted Claude Managed Agents, the work is split between two kinds of program. The server, `cma-server`, serves the API, runs the agent loop, stores agents, sessions, and each session's history, and calls your inference provider whenever the agent needs the model. It never runs an agent's shell or file tools.

Those tools belong to workers. A worker polls the server, takes work from it, and runs the shell and file tools in your sandboxes, the isolated workspaces that you host. The station needs a worker: an `ant beta:worker` command or an SDK worker. The worker does not isolate the agent's shell, so one started by hand belongs in a disposable container or VM holding nothing worth protecting.